**Adding components for a vertical on the commerce-agents merchant agent**

When a vertical needs components beyond the four built into the anthropics/commerce-agents reference merchant agent (`present_metrics`, `present_digest`, `present_change_preview` and `present_suggestions`), it registers its own as extensions. Guidance on this is in the commerce-ui-tools skill, to which the commerce-merchant-operations skill refers. The repository's examples take this route three times, adding `present_occupancy_calendar`, `present_plan_mix` and `present_event_pacing`.